**Q: How do Opus 4.7's effort settings trade score against tokens on UI automation, and does it spend more than Opus 4.6?**

Anthropic tested each thinking effort level (the setting that controls reasoning depth) on end-to-end UI automation tasks spanning desktop applications, browsers, and multi-application workflows, and published the results on May 13, 2026, in "Best practices for computer and browser use with Claude."

Claude Opus 4.7 at high effort came close to the highest task success rate while using roughly half the output tokens of max. Max used more tokens and produced the best score. Against Claude Opus 4.6, Opus 4.7 at low, medium and high effort used approximately the same number of tokens while improving the score on the OSWorld benchmark.